A customer's reply to an open question about an RFQ (request for quotation) never opens a second inquiry in the Claude for Manufacturing plugin. The reply revises the inquiry already on file, through the mechanism that also handles a revised RFQ. It does not jump straight to scoring either: it goes back through extraction at step 2 and is given a source reference of its own. Only after that does the gaps register get shorter and the step 6 bid/no-bid score get recalculated. This handling is set out in step 7 of the plugin's `customer-inquiry-intake` skill, published in anthropics/claude-plugins-official.